Running an agent at regular times without building or hosting a scheduler is possible in Claude Managed Agents. The developer sets a cron schedule, and at each firing the agent begins a fresh session and completes the assigned work. Anthropic calls this a scheduled deployment and introduced it as a public beta.